**Timeline: monday.com's move from add-on AI to an agent-first product**

This timeline follows the account in Aleksandra Todorova's claude.com article of August 20, 2026, which describes how monday.com rebuilt its work management platform around Claude. "Agent-first" here means a product architected around a human-agent collaboration model, in which people and AI agents work together.

**More than a decade before August 2026.** monday.com launched. Its core product was a visual interface that helped teams automate workflows and manage projects.

**First phase of the rebuild.** The rebuild unfolded in three phases. During the first, monday teams worked on embedding AI capabilities into the original platform.

**May 2025.** That first phase culminated in an internal "AI month," four weeks dedicated to shipping AI features or products across the company.

**After AI month.** Adoption was strong, but the team soon hit a ceiling. Orly Stern Izhaki, VP of Product, AI Works Platform at monday.com, called what the company had been building "AI dust": automations sprinkled onto existing workflows, neither embedded in them nor changing the product's fundamental value proposition. By Izhaki's account, the features helped users summarize text and categorize information but weren't creating sustained usage patterns.

**May 2026.** After months of intense work, monday launched the rebuilt product experience, described as the most significant change in its history. It uses context, workflows, boards, permissions, and governance that were already built in.

**August 20, 2026.** As of the article's date, customers had had more than 5 million interactions with agents on the platform since launch. More than 250,000 companies, from small and midsize businesses to Fortune 500 organizations, were using monday.com to manage their work.